**I assumed the `add-registry` command in Claude Cookbooks lists a shell tool like Bash among its allowed tools. Is that right?**

No. The frontmatter of `.claude/commands/add-registry.md` in anthropics/claude-cookbooks, meaning the settings block at the top of the file, names four tools, and Bash is not among them:

```yaml
---
allowed-tools: Read,Glob,Grep,Edit
description: Add a new notebook to registry.yaml
---
```

The four are Read, Glob, Grep and Edit. Edit is the one the command's instructions mention by name: after the user approves the proposed entry, Claude is told to use the Edit tool to append it to `registry.yaml`.